A freelance developer is building a web video room for a yoga studio, and nothing on the page works. Before digging into individual errors, she wants a fast way to rule out the usual mistakes.

The partner-built Zoom plugin for Claude, in the anthropics/knowledge-work-plugins repository, includes a Video SDK skill whose web troubleshooting guide opens with a six-point quick diagnostic checklist:

1. Does the code follow the SDK lifecycle, `createClient() → init() → join() → getMediaStream()`?
2. Is `getMediaStream()` called after `join()` has completed?
3. Is the app listening for the `peer-video-state-change` event?
4. Does it use `attachVideo()` rather than the deprecated `renderVideo()`?
5. Did the user grant camera and microphone access?
6. Is the browser supported (Chrome 80+, Firefox 75+, Safari 14+)?

The guide says to run through this list whenever something in a Zoom Video SDK web app isn't working.